**Where's the setting for the summarizer model?**

*Other frameworks I've used let me name a separate model for condensing history. I can't find that field on Claude's `compact_20260112` edit. What's it called?*

No such option exists. Threshold compaction, the beta Messages API feature that summarizes older context once a token trigger is reached, always uses the model specified in the request. If your request sets `model="claude-opus-5-6"`, Claude Opus 5.6 writes the summary as well as the reply. If it names Claude Sonnet 5.5, Claude Sonnet 5.5 does both jobs.

This is a current limitation: you can't choose a different model for the summary, whether a cheaper one or any other. Treat the request's `model` value as your choice of summarizer too.